Product names such as `12" <Pro> blade` fill the test set for a hardware-store search assistant, and they break the developer's custom eval page in table cells, in hover titles and in an embedded data block.

For hand-written pages in Claude's eval and hillclimb workflow (pages beyond the generated `report.html`), `build-report-lite.mjs` shows the pattern. A generator script sends every value through one escape function, in text and in attributes alike. Data embedded as JSON in a `<script>` block follows two more rules: write `<` as `\u003c`, and render with `textContent`, never `innerHTML`.

```js
// generator script; esc is the page's single escape function
const cell = `<td title="${esc(tag)}">${esc(text)}</td>`;
const json = JSON.stringify(rows).replace(/</g, "\\u003c");

// in the page
node.textContent = row.text;
```

These steps keep values read from disk as data, so the blade's name appears exactly as stored.